`name` is the key that selects a built-in tool in a `configs` entry, the per-tool override of the Claude Managed Agents toolset `agent_toolset_20260401`. The entry's `type` carries the same value; requests may omit it because the server infers it, and responses always include it. Besides `enabled` and `permission_policy`, entries for `web_search` and `web_fetch` also accept web settings.

```json
{ "name": "grep", "type": "grep", "enabled": true }
```